**A teammate insists `compaction_control:` worked in the Ruby gem right up to the `2026-10-21` upgrade. I remember errors much earlier. Who's right?**

You are. In the Claude Ruby SDK, the tool runner's `compaction_control:` option stopped working in v1.74.0, where passing it raised an `ArgumentError`. The SDK version that uses API version `2026-10-21` finishes the job: the option is gone altogether.

That option controlled client-side compaction, in which the SDK sent an extra request to summarize the conversation. Its replacement is server-side compaction, where the API does the summarizing. Remove `compaction_control:` from the call to `client.beta.messages.tool_runner`, then pass `betas: ["compact-2026-01-12"]` and a `context_management:` hash containing a `:compact_20260112` edit.